**Checklist before storing an API key for an agent**

Two questions shape a vault environment variable credential in Claude Managed Agents (beta), a credential type unavailable with self-hosted sandboxes. First, does the service read the key from a request header? Confirm it, because under header-only injection a service that looks in the body sees just the placeholder and refuses the request. Second, which exact hosts is the key for? List them under the credential's `networking`, set to `limited`. Header-only injection is the value `{"header": true, "body": false}` on `injection_location` (Java and PHP `injectionLocation`, C# and Go `InjectionLocation`).